Seeding a reply with an opening brace, by placing it in a final assistant turn, is a habit that Haiku 4.5 code may bring along. Claude Haiku 5.5 rejects this assistant prefill with a Claude API 400. The port ends the conversation on a user turn and gets its format from structured outputs. A separate rule governs the start of a conversation: opening with an `assistant` message yields a 400, so the first item in `messages` has the role `user`.